# Who does what in the math-proof siege skill: a comparison of roles

In the siege skill of the math-proof plugin for Claude Code, one hard mathematics problem is worked on in rounds by several parties. A query is a self-contained question written for a worker.

| Role | Filled by | How many | Job |
|---|---|---|---|
| Orchestrator | The Claude session | One | Runs the protocol and keeps the files in order |
| Judge | `math-proof-judge` subagent | A fresh one per step | Judges the mathematics |
| Worker | `math-proof-worker` or `math-proof-worker-deep` subagent | A fresh one per query | Does the reasoning |
| Bookkeeping script | A script | One | Prints one mechanical verdict |

The round number determines which of the two worker types is launched.

The judge and the orchestrator differ most in their contact with the mathematics. Each round the judge reads the workers' answers, rewrites the running summary, and adds claims to a ledger under the marks PROVED, REFUTED or OPEN. The orchestrator neither does nor judges any mathematics, and the skill tells it not to read the answer files at all. It checks whether an answer file exists with `test -s`, and the bookkeeping script decides whether that answer is finished.

Between steps, the orchestrator is told to "pass files, not paraphrases": it must not summarize mathematics in its own words anywhere a judge will read it.

Its remaining instructions concern procedure. It runs the steps exactly, acts on the verdict that the script prints, and never skips, merges or reorders steps because the problem looks easy or hard. It works unattended until the run ends, since nobody is there to answer questions.